**Prereqs for the New Relic connector for Claude? Do I have to get an admin to switch something on?**

Three things need to be in place before you connect Claude to New Relic:

- A New Relic account.
- MCP access enabled in your organization's feature control manager.
- A user role with MCP read permission.

MCP access is on by default, so that setting needs attention only if it has been turned off in your organization. The role is a separate requirement: even with MCP access enabled, your New Relic user needs a role that carries MCP read permission. The Advanced Compute add-on is additionally required for the connector's AI analysis tools.